A 400 on creating or updating an environment-variable vault credential in Claude Managed Agents can come from two mistakes in the setting for where the secret is substituted. One is ending up with neither the header nor the body enabled. The other is passing `null` where the value should simply be left out, whether for the whole object or a single boolean. That setting is `injection_location`, and a successful response reports the resolved `header` and `body` values every time.